**Five advisor consultations per support chat, total. Which parameter?**

None exists. Claude's advisor tool (beta, header `advisor-tool-2026-03-01`) has no built-in conversation-level cap, and `max_uses` limits a turn. Count the calls in your own code, and once you reach the ceiling, take the advisor out of `tools`. In Python:

```python
advisor_calls += sum(
    1 for block in response.content
    if block.type == "server_tool_use" and block.name == "advisor"
)
```

The `advisor_tool_result` blocks can stay in your message history. Keep sending the beta header, and remove the tool only when no advisor call is pending.

Watch out if the history also holds thinking blocks. Removing the tool invalidates them, and the request can get a 400 error unless `thinking.block_binding.prefix_mismatch_behavior` is set to `"drop_block"` (beta, header `thinking-binding-controls-2026-08-01`).